**Where the name `claude-code-reinvent` comes from**

AWS resources in the long-horizon coding agent demo shown at re:Invent 2025 carry the prefix `claude-code` by default, while the stack name and secret paths take the suffix `reinvent`. Two settings of the CDK stack in the archived anthropics/riv2025-long-horizon-coding-agent-demo repository supply these values, and either can be overridden on `cdk deploy` with `-c key=value`. The suffix is set by the `environment` context variable, and the prefix is set by `projectName`.